Running static analysis locally from Claude Code, whether across a repository or on particular files, involves several steps: installation, initialization, managing dependencies, performing dry-runs, and producing analysis results as JSON output. One skill in the Codacy plugin handles each of these by way of the Codacy Analysis CLI, and that skill is named `codacy-analysis-cli`.